Information that outlives a session in Claude Managed Agents (beta) is kept as separate text documents grouped in a shared container. Take a research agent that saves one document of open questions and another of sources already checked. Each document must stay at or under 100KB, and each is called a memory. The container that holds both belongs to the workspace, persists across sessions, and is called a memory store. A session is attached to the store, while individual documents are created, read, updated and deleted as memories.